**Q: How do I get started with the LaunchDarkly plugin in Claude, and do I need special commands?**

Install the LaunchDarkly plugin, sign in to LaunchDarkly when you're prompted, and then ask Claude for what you need in plain language. Special commands aren't required. Example requests from the plugin's listing include "Which flags are stale and safe to remove?" and "Roll out new-checkout to 10% of users in production." If you would rather call a particular skill directly, the skills are also available in this form, with the skill's name in place of the placeholder:

```
/launchdarkly:<skill-name>
```